**Q: AWS, vault credential create. How do I say which workspace?**

Use a header. In the Claude Platform on AWS example for creating a Managed Agents vault credential (beta), the workspace is passed as `anthropic-workspace-id: $ANTHROPIC_AWS_WORKSPACE_ID`, and it does not appear in the URL:

```bash
curl https://aws-external-anthropic.$AWS_REGION.api.aws/v1/vaults/$VAULT_ID/credentials \
    -H 'Content-Type: application/json' \
    -H 'anthropic-version: 2026-10-21' \
    -H 'anthropic-beta: managed-agents-2026-04-01' \
    --aws-sigv4 "aws:amz:$AWS_REGION:aws-external-anthropic" \
    --user "$AWS_ACCESS_KEY_ID:$AWS_SECRET_ACCESS_KEY" \
    -H "x-amz-security-token: $AWS_SESSION_TOKEN" \
    -H "anthropic-workspace-id: $ANTHROPIC_AWS_WORKSPACE_ID" \
    -d '{
          "auth": {
            "token": "bearer_exampletoken",
            "mcp_server_url": "https://example-server.modelcontextprotocol.io/sse",
            "type": "static_bearer"
          },
          "display_name": "Example credential",
          "metadata": {
            "environment": "production"
          }
        }'
```

Set the shell variable `ANTHROPIC_AWS_WORKSPACE_ID` to your workspace's ID before running the command. The Google Cloud (Anthropic managed) example differs here, since it puts the workspace ID in the URL path.